**Suspect my Claude WIF failures come from signing keys. Is the remedy the same for every issuer?**

No, it follows the issuer's JWKS mode. A JWKS (JSON Web Key Set) holds the keys against which Workload Identity Federation (WIF) checks your JWT's signature. Three key problems produce `401 authentication_error`: the JWKS fetch failed, the JWKS is stale, or the JWT was signed with a key that the JWKS doesn't contain. For an issuer in `inline` mode, update the issuer with the rotated keys. For `discovery` or `explicit_url` mode, confirm that the JWKS endpoint is reachable on port 443. The response message stays `Authentication failed` in every case, so check the Claude Console's authentication history for the deny reason.